# Building a scope list from a report's columns

A quick way to choose scopes (permissions) for an Enterprise Admin API key is to write down the data that a job needs and match each item to a scope. Here the job is a security audit report for a Claude Enterprise organization, with six items.

**Step 1: mark what `read:org_audit` covers.** This read-only audit scope includes all read endpoints of Admin API user management and of the Compliance API, all `GET` endpoints of the Plugins API and the Connectors API (beta), and the IP allowlist read endpoint (beta). Nothing else is included.

| Report item | Covered by `read:org_audit`? |
|---|---|
| Members and their roles | Yes |
| Plugin settings | Yes |
| IP allowlist | Yes (beta) |
| Who made a Security posture attestation | Yes, where the endpoint returns it for the organization |
| Spend limit for each member | No |
| Token usage and cost | No |

**Step 2: fill the gaps.** The last two rows belong to the Spend Limits API and the analytics APIs. Add `read:spend_limits` and `read:analytics`. A second key isn't required, since scopes from different APIs can share one key.

**Step 3: note what arrives unrequested.** The report has no column for conversations, yet the key may be able to read them. If the Compliance API is enabled, `read:org_audit` opens members' chats, files, projects, artifacts, and session transcripts.

**Result.** The primary owner creates one key with `read:org_audit`, `read:spend_limits`, and `read:analytics`.